In `tool_choice`, the Claude API parameter that governs tool use, type `any` obliges Claude to use at least one tool, while type `tool` obliges it to use the one identified by `name`. Together they are called forced tool use. Eight models answer either value with a 400: Claude Fable 5.2, Claude Mythos 5.2, Claude Fable 5.1, Claude Mythos 5.1, Claude Opus 5.6, Claude Opus 5.5, Claude Sonnet 5.6 and Claude Sonnet 5.5.

```json
"tool_choice": {"type": "any"}
```

```json
"tool_choice": {"type": "tool", "name": "search_database"}
```